**Reference: where interleaved thinking runs**

Interleaved thinking lets Claude reason about a tool result before its next call or its answer. This entry lists the models, platforms, and data retention status for the feature.

*Models, by family*

- Fable: `claude-fable-5-2`, `claude-fable-5-1`, `claude-fable-5`
- Mythos: `claude-mythos-5-2`, `claude-mythos-5-1`, `claude-mythos-5`, `claude-mythos-preview`
- Opus: `claude-opus-5-6`, `claude-opus-5-5`, `claude-opus-5`, `claude-opus-4-8`, `claude-opus-4-7`, `claude-opus-4-6`, `claude-opus-4-5-20251101`
- Sonnet: `claude-sonnet-5-6`, `claude-sonnet-5-5`, `claude-sonnet-5`, `claude-sonnet-4-6`
- Haiku: `claude-haiku-5-5`, `claude-haiku-4-5-20251001`

*An exception for two models*

Claude Opus 4.5 (`claude-opus-4-5-20251101`) and Claude Haiku 4.5 (`claude-haiku-4-5-20251001`) are supported with a condition. They interleave only when a request uses extended thinking, which is deprecated, together with the beta. The beta header is `interleaved-thinking-2025-05-14`. This condition holds on every platform named below.

*Platforms*

The feature is stable on the Claude API, on Amazon Bedrock and Amazon Bedrock (bedrock-runtime), on Claude Platform on AWS, and on Microsoft Foundry. It is also stable on Claude Models on Google Cloud, in both the Anthropic managed and the Google managed offerings.

*Data retention*

Interleaved thinking is eligible for zero data retention, abbreviated ZDR. The eligibility comes with a qualification: restrictions apply to Covered Models.

*Products*

In the Messages API, interleaving arrives by default as part of adaptive thinking. Managed Agents sets adaptive thinking itself, so there the feature is always on.